Every launch memo from `/launch-review`, a skill in Anthropic's product-legal plugin, includes mandatory checks drawn from the questions the company's general counsel (GC) always raises. The plugin learns them at setup by asking what the GC brings up in each launch review. Next to that, it asks for the realistic worst outcome of a failed launch and wants more than "someone sues us": the party, the grounds, and whether the claim would stick. Both sit under "What keeps you up at night?" in `cold-start-interview`, in the anthropics/claude-for-legal repository.